Which platforms list no limit on how a PDF is handed to Claude, whether by URL, as base64 data, or by `file_id`? Three of them run PDF support as a stable feature with no source-type note attached. One is the Claude API itself, another is Claude Platform on AWS, and the third is Claude Models on Google Cloud (Anthropic managed). The other supported platforms, such as Amazon Bedrock and Microsoft Foundry, do carry such notes.